Ploy's plugin in the Claude marketplace gives Claude tools for working with Ploy, an AI marketing platform. Part of its tool list is the following group of eleven names, which appear alongside others such as `ploy_start` and `ploy_stop`. One of the eleven, `ploydb_column`, is spelled with `ploydb_` where the rest use `ploy_`.

```
ploy_sites
ploy_site_status
ploy_site_publish
ploy_site_publish_status
ploy_visitors
ploy_form_submissions
ploy_artifact
ploy_artifacts
ploy_document
ploy_documents
ploydb_column
```